Java access to Claude Platform on AWS takes the main SDK artifact and the AWS artifact together, in Maven (shown here at version 3.27.0) or in Gradle:

```xml
<dependency>
    <groupId>com.anthropic</groupId>
    <artifactId>anthropic-java</artifactId>
    <version>3.27.0</version>
</dependency>
<dependency>
    <groupId>com.anthropic</groupId>
    <artifactId>anthropic-java-aws</artifactId>
    <version>3.27.0</version>
</dependency>
```

With both present, a region is set by `.region()`, a named profile by `.awsProfile()`, an AWS key pair by `.awsAccessKey()` and `.awsSecretAccessKey()`, and an API key by `.apiKey()`. The Java name for this beta client is `AwsBackend`.